**My notes from a while back list `claude-sonnet-4@20250514` as the Sonnet to use on Google Cloud. Still current?**

Those notes need an update. That string is the ID for Claude Sonnet 4, which is deprecated on Claude Models on Google Cloud (Google managed). Four newer Sonnet models are listed, and none has a date in its Agent Platform API model ID:

- Claude Sonnet 5.6: `claude-sonnet-5-6`
- Claude Sonnet 5.5: `claude-sonnet-5-5`
- Claude Sonnet 5: `claude-sonnet-5`
- Claude Sonnet 4.6: `claude-sonnet-4-6`

Check your endpoint before switching. Regional endpoints, which send requests to one named region, serve Claude Sonnet 4.6 and earlier models only, so Sonnet 5, 5.5 and 5.6 need a global or multi-region endpoint.